Specific agents can be named in advance for subagents or workflows in the Claude Managed Agents beta. Write a plain ID such as `"agent_abc123"`, use `{type: "agent", id, version?}` when a version should be stated, or use `{type: "self"}`. As many as 20 such items fit in the list, which is optional and available on `workflows` and on `subagents` when that member of `multiagent` is enabled. The list is called `predefined_agents`.

```json
{
  "type": "multiagent_20261001",
  "workflows": {
    "type": "enabled",
    "predefined_agents": [{ "type": "agent", "id": "agent_def456", "version": 4 }]
  }
}
```